"Will our requests still land in our own storage?" a hotel chain asks the company behind its guest-messaging assistant. The chain supplied its own bucket and key, and the vendor is about to reroute its requests.

The answer on Claude Platform is no. Once the vendor moves the chain off Enterprise Frontier Safeguards (EFS), requests go through the workspace without EFS, and that workspace doesn't use a customer's own bucket or key. It applies its own settings for storage, retention and Anthropic Human Review.

The chain's existing setup isn't detached by the move. A customer-held bucket, along with any key, stays attached to the customer's linked workspace after the traffic leaves. Because the chain holds its own bucket, the vendor asks it before moving any traffic.